**Old browsers and missing SharedArrayBuffer**

A Chrome release earlier than version 92, or some other browser limitation, may explain why a Zoom Meeting SDK Web page lacks shared memory even though it sends Cross-Origin-Opener-Policy (COOP) and Cross-Origin-Embedder-Policy (COEP) headers. The Zoom plugin's guide presents this as a possible cause only. Bringing the browser up to its latest version comes first. Incognito browsing gets a check too, as some extensions can interfere, and the developer confirms that neither COOP nor COEP is absent. These steps apply when headers are present but SharedArrayBuffer remains unavailable.